The Admin API's key management endpoints on Claude Platform, including List API Keys and Retrieve API Key, return a partly hidden hint of each key's secret. They never return the secret itself, so their responses cannot supply a credential for calling Claude. To get a usable key, create one on the API keys page in the Claude Console at `platform.claude.com/keys/api-keys`. The key's expiration is chosen there at creation and cannot be changed afterward.